Hannah drew a button for her startup's dashboard and sent it to an engineer, who replied with a string of questions. What does it look like while loading? Is there a smaller version? Can someone reach it without a mouse? She wants to know what a finished element should specify.

According to the design-system skill in Anthropic's Design plugin, a component is a reusable UI element with five things defined. Its variants are primary, secondary and ghost. Its states are default, hover, active, disabled, loading and error. Its sizes are sm, md and lg. Its behavior covers interactions and animations, and its accessibility covers ARIA and keyboard use.

Each of the engineer's questions maps onto that list: loading is a state, the smaller version is a size, and mouse-free use falls under accessibility.